**Troubleshooting: server messages in the Claude Code `/plugin` Errors tab**

Three messages in the **Errors** tab of `/plugin` concern servers that a plugin declares.

**`Bundled MCP server "<name>" was not started: it needs configuration`**

The plugin includes an MCPB bundle, a packaged MCP server. The bundle's own manifest has a `user_config` block declaring settings that it needs from you, and a required one has no saved value, so the server was left unstarted. Supply the value in either of two ways. For a plugin from a marketplace, open `/plugin`, select the plugin on the **Installed** tab, and choose **Configure**. From the shell at install time, add `--config <server>.<key>=<value>` to `claude plugin install`. That flag needs Claude Code v2.1.285 or later and applies only when the bundle is packaged inside the plugin.

**`Invalid LSP server config for ".lsp.json"`**

At least one entry in the plugin's language server file is invalid, and Claude Code skipped the file. This can appear after `claude plugin validate` succeeded, since that command lets an invalid `.lsp.json` pass. Loading the plugin and reading this tab is the way to check the file, so fix the entry and load the plugin again.

**`LSP server "<name>" is not used for <ext> files`**

This warning means that two enabled language servers claim the same file extension. Claude Code assigns one server per extension: the first registered handles those files, and the server named in the warning isn't used for them. The two servers can come from the same plugin or from two different plugins.